**Three endpoints under one set of data terms**

The data-handling terms of Claude Managed Agents, a beta product, are tied to three API paths:

* `/v1/agents`
* `/v1/sessions`
* `/v1/environments`

A useful habit when reading an integration is to search it for these paths. Traffic to any of them falls under the Managed Agents terms, and those terms consist of two statuses.

The first concerns zero data retention, abbreviated ZDR. Managed Agents is not eligible for it, and neither is the agent toolset, the group of built-in tools such as `bash`, `read` and `grep` that Claude can use on its own. One exception exists: self-hosted Managed Agents under Legacy ZDR. Both parts of that phrase matter. The deployment has to be self-hosted, and it has to be under Legacy ZDR.

The second concerns HIPAA, where the status of the three endpoints is also "Not eligible". The self-hosted exception is written for ZDR, and no counterpart is given for HIPAA.

Of the three paths, `/v1/sessions` shows most directly how data lives in the product. A session is where the agent does its work and calls its tools, and it is a stateful resource. Its transcript does not disappear when the task is finished. It persists until the developer deletes it.

Consider an agent that tidies a repository's changelog every night in a new session. After thirty nights with no deletions, thirty transcripts exist. If the team removes the ten oldest, twenty remain, and those stay until someone removes them as well.